**Q: I'm writing my first programmatic tool calling loop on the Claude API. The model's script pauses to call my tool. Is sending back the tool result enough to get it going again?**

You also need to send the container ID. In programmatic tool calling, the model writes a script that runs in a code execution container, and a paused script resumes only in its own container. Whenever a response includes a container, carry its ID into the next request as the `container` parameter. In Python, with `m` as the response message and `extra` as a dict of keyword arguments passed on each request:

```python
if m.container:
    extra["container"] = m.container.id
```

Run this check after every response, so the request carrying your `tool_result` blocks includes `container=m.container.id`.